**Code review: two documents, one missing citations field**

This Python change builds the block list for a Claude API message. It sends a store's returns policy and warranty as document blocks (which carry documents such as PDFs or plain text) and the customer's question as a text block.

```python
[
    {
        "type": "document",
        "source": {"type": "text", "media_type": "text/plain", "data": returns_policy},
        "title": "Returns policy",
        "citations": {"enabled": True},
    },
    {
        "type": "document",
        "source": {"type": "text", "media_type": "text/plain", "data": warranty},
        "title": "Warranty",
    },
    {"type": "text", "text": "My opened blender broke after a month. Can I still return it, or is it covered?"},
]
```

**Blocking: the request will fail.** The first document has citations on and the second doesn't. The API returns an error when some blocks enable citations and others don't. The field on the policy doesn't carry over to the warranty, and no setting exists that covers the whole request. Add `"citations": {"enabled": True}` to the warranty block.

**Approved: block shape.** The first block is correct for plain text. The `source` has `"type": "text"` and `"media_type": "text/plain"`, and `data` holds the document's text as a string. Both titles are readable, which helps because the `title` appears in each citation.

**Note: order matters downstream.** Citations, the quotes attached to Claude's answer, name their document through `document_index`, which follows the order of sending. With this list the returns policy is 0 and the warranty is 1. If someone later swaps the two blocks, those numbers swap as well, so any display code that maps an index to a document should use the same order as the request.